The Binder Gauntlet step catalogue, part of the miniprotein binder design guide in Anthropic's anthropics/life-sciences repository, gives a simple scheduling rule for a machine with one GPU. Only one GPU step, such as backbone generation or complex re-prediction, should run at a time. While that step is running, the CPU work gets done: reading earlier results, running the `binder-gauntlet` skill's checks, and working on the report. The skill's cheap checks cost no GPU time.